`cost_report`, reached at `GET /v1/organizations/cost_report` in the Claude Admin API, is a legacy report with daily granularity. Its data ends at the last UTC midnight, so the current day never appears in it. Same-day dollars are available solely from `GET /v1/organizations/analytics/cost` in the beta Usage and Cost Analytics API. Even that endpoint covers today only as far as the response's `data_refreshed_at`, the field marking where complete data ends. Analytics data typically lands within 4 hours and can take up to 24.